HTTP status 200 accompanies every refusal from the Claude API, where a refusal is the response produced when a safety classifier declines a request. Because 200 signals success, error handlers let the response through and automatic retries do not fire. Detection falls to the application: compare `stop_reason` with `"refusal"` first, and read `content` only when the two differ.

```python
if response.stop_reason == "refusal":
    print("This request was declined.")
```